The charter of the Model Context Protocol (MCP) Tool Annotations Interest Group was first recorded on 2026-04-20. Its changelog entry for that date read "Initial charter". The document sets out the group's mission, scope, leadership, membership and discussion topics, all centered on the role that tool annotations play in making agentic systems safe and usable across the MCP ecosystem.